**Q: Our leadership is tempted to ban AI tools outright. Has anyone at a security company like Cyera weighed in on whether that works?**

Joe Tustin, Principal Technologist for Applied AI at the cybersecurity company Cyera, argued against it in Anthropic's Claude Enterprise case study. "Saying no AI is not a strategy," he said. "You end up with people that use AI on their own, completely outside their company's network." This is shadow AI: employees finding their own AI tools without their security team's oversight, a pattern the case study says Cyera's own customers show. Tustin's recommendation was to provide an alternative: "If you're worried about shadow AI, you need to give them a sandbox environment to test in."